A language-tutoring startup has chosen its Claude model and effort setting and won't revisit either. Learners still wait too long for corrections, so an engineer rewords the prompt by hand each afternoon and eyeballs a few replies. The team already has an eval that runs.

`/claude-api hillclimb`, a subcommand of the `/claude-api` skill, fits this stage. Given the goal "Cut latency", it tries different prompt wordings against the project's eval, which replaces the eyeballing with a quality check. It suits the point where model and effort are settled and wording is what remains to tune.

The engineer can run `/claude-api hillclimb` with that goal, or reach it through `/claude-api latency-optimize`. The second route first explains, for this code, where wording can shorten the wait and where it can't. It then offers `hillclimb` once and, on a yes, carries on with it in the same session.